**Testing a backdrop and fixing a blank one**

Seeing a Claude Code mod's backdrop takes a new local session in the Code tab of the Desktop app; a terminal session won't display it. Before opening that session, put the mod under `~/.claude/skills/`. If the Desktop app then shows a blank backdrop and the mod draws it with an `Svg` element, the thing to check is whether the markup meets the backdrop `Svg` limits. The `$.theme.set` call that requests the backdrop needs v2.1.319 or later.